**The Tools tab of the MCP Inspector**

The Tools tab lists all tools available from the Model Context Protocol (MCP) server being tested in the MCP Inspector, the browser-based debugger included in the Python MCP SDK. Selecting a tool from the list displays its details and its input fields. For example, selecting `read_doc_contents` on a document server shows a panel with a `doc_id` input field.